**Pre-payroll checklist: four signals to read before staging anything**

The connector notes in Anthropic's small-business plugin name fields that Claude should examine before changing payroll data in Gusto or Intuit QuickBooks.

**Is the current Gusto run in the list?** Called without arguments, `list_payrolls` returns pay periods ending between six months ago and today, which leaves out a period still in progress. The run to stage is found with `processing_statuses: unprocessed` and an `end_date` as far as three months ahead; the item with the nearest `check_date` is the one.

**Does that run have a roster?** `calculated_at: null` with empty `employee_compensations` marks a roster that is not yet materialized. One `update_payroll` call carrying an empty `employee_compensations` array populates it, and the real update follows. Hourly lines are editable only for nonexempt FLSA statuses, while a salaried adjustment belongs in `fixed_compensations` under an existing name.

**Where do the hours come from?** Gusto's `list_time_records` takes the period's start and end dates. Its `source` value decides what else is present: `shifts` for `native`, `timesheets` for `third_party`, and neither for `none`. Only third-party records are returned for a company that has both. Contractor clock times are null unless an admin entered them.

**Is QuickBooks payroll ready?** `qbo_payroll_get_company_payroll_readiness` may say `has_employees: false` even though `qbo_payroll_get_employees` gives a `total_count` for the same company. Both answers are read and reported, and nothing is staged while readiness says not ready.

If the QuickBooks profit and loss report is also consulted, `profit_loss_quickbooks_account` reports `totalExpenses`, `grossProfit` and `grossProfitMargin` as 0 / 100%, and the real figures are in the rows and `monthlyBreakdown`.